# Worked example: three results from one memory-limit close

In a Claude Managed Agents (beta) session with async tools, an agent's script has three open calls: a `bash` command, a lookup on an MCP server, and a custom tool named `quote_shipping` that your code answers. The thread's open scripts pass their shared memory limit, and the server ends this script. All three calls are closed, each with a different event type:

| Call | Result the server writes |
| --- | --- |
| `bash` (built-in) | `agent.tool_result` |
| MCP lookup | `agent.mcp_tool_result` |
| `quote_shipping` (custom) | `user.custom_tool_result` |

Every one of them has `is_error` set to `true`. This Python check over events parsed from JSON finds the candidates:

```python
RESULT_TYPES = {"agent.tool_result", "agent.mcp_tool_result", "user.custom_tool_result"}

def is_error_result(event):
    return event["type"] in RESULT_TYPES and event.get("is_error") is True
```

Java and PHP clients read `isError`, and C# and Go clients read `IsError`.

The third row surprises many developers. The event name starts with `user.`, yet the server wrote it. If your code finishes the quote and sends its answer afterward, the answer has no effect on the call, although the thread can go `running` and then idle again.

The memory limit is one trigger among several. The same closes follow when you interrupt, when the agent ends the script, when the server can't resume it, when a rule at the budget cap ends it, when an error ends scripts, or when a stop other than the budget fails a workflow run's thread.

One caution applies to self-hosted sandboxes: a worker can still run a call that the server closed, such as when it next claims the session, so a close there doesn't prevent the action.